**Reducing errors on complex tasks with Claude**

Errors and inconsistencies are more likely when Claude has to deal with every part of a complicated job simultaneously. Splitting the job into smaller, more manageable pieces lets Claude focus on each one individually, which raises accuracy. The technique is called chaining prompts, or prompt chaining, and this rationale for it appeared in reference answers from the evaluation set of Anthropic's Claude Cookbook guide "Retrieval augmented generation", published July 2, 2024.